**My `worker` pods in the `inference` namespace need a SPIFFE ID to call the Claude API. What do I pass as parent and selectors?**

For Workload Identity Federation, a pod's SPIRE registration entry typically selects on its namespace and Kubernetes service account:

```bash
kubectl get node <node-name> -o jsonpath='{.metadata.uid}'

spire-server entry create \
  -spiffeID spiffe://prod.example.com/ns/inference/sa/worker \
  -parentID spiffe://prod.example.com/spire/agent/k8s_psat/prod-cluster/NODE_UID \
  -selector k8s:ns:inference \
  -selector k8s:sa:worker
```

The first command prints the node's UID, which replaces `NODE_UID` in the second. Be aware that this `parentID` is the auto-generated agent ID of one single node. If the pods can run anywhere in the cluster, parent the entry to a SPIRE node alias instead, so that it matches workloads on every node.